Marketing analyst Sofia reports that previews of what Claude builds show up blank and that the little logos beside connectors are missing. A colleague on Linux adds that spellcheck has no dictionary. Their company runs Claude Desktop on third-party (3P) behind a strict firewall.

These features rely on the non-essential service hosts. While `disableNonessentialServices` is `false`, the IT team allows these on the perimeter firewall:

- `www.google.com` and `*.gstatic.com` for connector and site icons
- `www.claudeusercontent.com` for the artifact preview iframe
- `cdnjs.cloudflare.com`, `fonts.googleapis.com`, and `cdn.jsdelivr.net`, the content delivery networks (CDNs) for artifact preview assets
- `redirector.gvt1.com` for the spellcheck dictionary download on Linux, and `*.gvt1.com` for its redirect targets

The two `gvt1.com` entries apply to Linux devices. All of this traffic is HTTPS on port 443, allowlisted by hostname.